**Do I need both IP allowlist scopes to fetch the list and then update it?**

*I've learned to pair read and write scopes on Enterprise Admin API keys. My script gets our Claude Enterprise IP allowlist, edits it, and sends it back. Should I add `read:ip_allowlist` next to `write:ip_allowlist`?*

You don't have to. `write:ip_allowlist` allows both reading and replacing your organization's IP allowlist, so it handles the fetch and the update by itself.

Your habit is correct everywhere else. Write and delete scopes on an Enterprise Admin API key normally exclude read endpoints, and `write:ip_allowlist` is the only exception. Select `read:ip_allowlist` when a key should view the allowlist without being able to replace it. Note that the Admin API's IP allowlist endpoints are in beta.